MCP tunnels on Claude Platform, a research preview that connects a workspace to private Model Context Protocol servers, support 20 models. Grouped by family, they are:

- Fable: `claude-fable-5-2`, `claude-fable-5-1`, `claude-fable-5`
- Mythos: `claude-mythos-5-2`, `claude-mythos-5-1`, `claude-mythos-5`, `claude-mythos-preview`
- Opus: `claude-opus-5-6`, `claude-opus-5-5`, `claude-opus-5`, `claude-opus-4-8`, `claude-opus-4-7`, `claude-opus-4-6`, `claude-opus-4-5-20251101`
- Sonnet: `claude-sonnet-5-6`, `claude-sonnet-5-5`, `claude-sonnet-5`, `claude-sonnet-4-6`
- Haiku: `claude-haiku-5-5`, `claude-haiku-4-5-20251001`